**A conversation about narrowing tool access**

Two engineers are planning a Claude Managed Agents (beta) setup with the `multiagent_20261001` type, which Amazon Bedrock does not offer.

**Priya:** Only the researcher should touch GitHub. Where does that restriction go?

**Tomas:** In the definitions. The researcher gets `mcp_servers=[{"type": "url", "name": "github", "url": "https://api.githubcopilot.com/mcp/"}]` and `tools=[{"type": "mcp_toolset", "mcp_server_name": "github"}]` in its Python create call. The lead, the agent that the session runs, omits the server and therefore has no access. The session's vault still hands the GitHub credential to the researcher's thread.

**Priya:** Suppose the lead declares a server of its own. Can I keep that one from the agents it defines on the fly?

**Tomas:** Those are inline agents, and no. An inline agent has no definition to trim. It works with the lead's MCP servers and tools.

**Priya:** Then I want listed agents only.

**Tomas:** Turn `inline_agents` off under both settings, and give each at least one listed agent:

```json
{
  "multiagent": {
    "type": "multiagent_20261001",
    "subagents": {
      "type": "enabled",
      "inline_agents": { "type": "disabled" },
      "predefined_agents": ["agent_01J8XkN5uT3vHpLqRfWdY2", { "type": "self" }]
    },
    "workflows": {
      "type": "enabled",
      "inline_agents": { "type": "disabled" },
      "predefined_agents": [
        { "type": "agent", "id": "agent_01Lm4cV8yQ2tNs7XbKdR5h", "version": 2 }
      ]
    }
  }
}
```

**Priya:** What does the `self` entry allow?

**Tomas:** Copies of the lead doing the work. Remember them when you send agent configuration overrides at session creation. An override can replace the MCP servers of the lead and of its `self` copies, while agents referenced by ID are unaffected.